Marcus, an engineering manager at a fintech company, has three projects asking for time to speed up their Claude API calls: a phone support bot, a transaction screening step, and a tool that briefs traders. He wants to know why each one truly needs speed.

The Claude Cookbook notebook "Latency Optimization on the Claude API" names three reasons, and his projects match them. A real-time product experience, like a call center voice agent, needs low latency to work as a live product. A time-sensitive dependency, like a fraud check, has to clear before payment authorization times out. Some results also lose value the longer they take, such as a summary of an earnings call that traders need before the market reacts. Marcus can sort each request by which of these pressures applies.